**Token renewal under workload authorization grants**

Workload authorization grants (WAG), a beta feature of Claude Managed Agents, let an agent call an MCP server under its own identity. Anthropic signs a short-lived JWT, the grant, and exchanges it at the server's authorization server for an access token. The first token request happens the first time a call needs a token. Anthropic requests a new token in two situations: when the current one nears expiry, and when the server returns a 401.